Overnight, with nobody at a desk, a print shop's agent reformats order files. The job never needs the internet. The developer saw a run stall waiting for approval and drafted a handler that approves everything.

In Claude Managed Agents, the `agent_toolset_20260401` entry in `tools` has a `default_config` for defaults and a `configs` list for per-tool settings. This Python definition turns both web tools off:

```python
agent = client.beta.agents.create(
    name="Order Formatter",
    model="claude-opus-5-6",
    tools=[
        {
            "type": "agent_toolset_20260401",
            "default_config": {"enabled": True, "permission_policy": {"type": "auto"}},
            "configs": [
                {"name": "web_fetch", "enabled": False},
                {"name": "web_search", "enabled": False},
            ],
        },
    ],
)
```

The stall comes from the `auto` permission policy, under which a call can pause for approval. The approve-everything handler is the wrong fix: never answer `allow` to every paused call. When nobody is watching the run, answer `deny`, using a `user.tool_confirmation` event whose `tool_use_id` is the paused call's ID and whose `result` is `"deny"`.